**Will the Claude add-in run in PowerPoint 2019? What about my iPad?**

Neither one works. The Claude for PowerPoint add-in does not run on PowerPoint 2016 or 2019 under a perpetual or volume license, on PowerPoint for iPad, or on PowerPoint for Android. Older builds of Microsoft 365 PowerPoint that fall below the SharedRuntime threshold are also unsupported.

The versions that do work are PowerPoint on the web, PowerPoint on Windows with a Microsoft 365 subscription at build 16.0.13127.20296 or later, and PowerPoint on Mac version 16.46 or later. The Mac version also needs macOS 13.3 or later; on an earlier macOS, use PowerPoint on the web in a current browser.